**How to Run Discovery for an Agent Use Case**

These steps follow Step 02, "Discover the use case," in the playbook that Anthropic's forward deployed engineering (FDE) team published on December 7, 2026.

1. **Protect expert time.** The FDE team finds that process knowledge in most enterprises lives with busy practitioners, and that written versions are missing or often stale. Gather what speeds discovery: well-defined standard operating procedures (SOPs), clearly stated edge cases, one business DRI to settle conflicting information, subject matter experts (SMEs) with dedicated review time, and session recordings for Claude to analyze.

2. **Hold a series of deep-dive sessions.** Bring business SMEs and engineers together, watch the workflow from end to end, and capture each step along with the systems and tools it uses.

3. **Record the baseline.** Note volume, cycle time, error rate, and whatever quality measure the team uses. These numbers become the value baseline for the use case.

4. **Draft the Agent Requirement Document (ARD).** Similar to a product requirement document, it covers:
   - Business problem and impact
   - Current-state workflow
   - Proposed agent scope
   - Guardrails and human review
   - Evaluation and success criteria
   - Security and governance
   - Roles, risks, and timeline

5. **Surface risks and dependencies in every section.** Found now, each one gets an owner and time to be resolved alongside the build. Found the week before go-live, the same issues typically push the timeline out.

6. **Check the scope against the draft.** It gives an early indication of whether the scope is too narrow to scale or too wide to be technically feasible.

When discovery ends, the ARD is the working document from which agent design begins.